**How to make a force-enabled plugin's hooks harder to edit in Claude Code**

Force-enabling a plugin in managed settings (the settings your organization deploys) lets its hooks run under `allowManagedHooksOnly`, but it does not protect the hook files. When Claude Code runs the plugin from a copy in the developer's `~/.claude/plugins` directory, the developer can edit its hooks, and plugins from a remote marketplace run from that copy. Choose one of two setups.

**Setup A: move the hook into managed settings**

1. Define the hook in the same managed settings where you set `allowManagedHooksOnly`.
2. If the hook runs a script, place the script on each machine in a directory that only an administrator can write to. The parent directories need the same restriction.

The hook is now as hard to edit as the managed settings themselves. A developer who has admin rights on the machine can still change those settings.

**Setup B: keep the hook in its plugin**

1. On each machine, deploy the plugin's marketplace to a directory writable only by an administrator, parent directories included.
2. Declare that directory by absolute path in the managed `extraKnownMarketplaces` setting.
3. In the marketplace, list the plugin by relative path, so that Claude Code runs it from that directory.
4. If the plugin needs Node.js packages, install them yourself in the plugin's folder inside the marketplace directory.
5. If you restrict marketplaces with `strictKnownMarketplaces`, add the marketplace directory to that list. Without this entry, Claude Code refuses to register the marketplace.